`/computeMetadata/v1/instance/service-accounts/default/identity` is the path on `http://metadata.google.internal` that returns a signed identity token on demand inside a Google Cloud workload. It is called with `GET` and the header `Metadata-Flavor: Google`. For Workload Identity Federation (WIF) to the Claude API, the query string sets the audience and the full format:

```text
GET http://metadata.google.internal/computeMetadata/v1/instance/service-accounts/default/identity?audience=https://api.anthropic.com&format=full
Metadata-Flavor: Google
```

The workload later exchanges this token for a short-lived Claude API access token.